**Every message fails after a restart from the wrong window**

A game studio developer is testing an agent that writes dialogue for side characters. She restarted her self-hosted Claude Managed Agents stack from the terminal where she chats with the agent. Now every turn fails, and the readiness check stays `degraded`.

That terminal had been set up to point the `ant` CLI at her own server:

```bash
export ANTHROPIC_BASE_URL=http://127.0.0.1:8400
```

When `docker compose up` runs there, Docker Compose passes the variable to the server. The server then calls itself instead of the Claude API.

To repair it, she switches to a terminal where `ANTHROPIC_BASE_URL` isn't set and runs:

```bash
docker compose up -d
```

The recommended arrangement for this development stack uses two terminals: the first for `docker compose` commands, and the second for `ant` with its exported variables.